A front-end developer uses Claude Code in VS Code. A long test command is holding up her session, and she also wants her editor sessions connected to Chrome by default.

Claude Code 2.1.287 made two VS Code changes that apply. It added "Run in background" to a running command or sub-agent. Choosing it moves the command or sub-agent to the background, so she can keep working while the tests run.

The release also changed the Claude in Chrome "Enabled by default" switch so that it connects the editor's own sessions too. Once she turns the switch on, her VS Code sessions are connected. Those sessions still ask before browser actions, so she continues to be asked first.